Austin Lau of Anthropic draws the line between Claude chat and Claude Cowork by the kind of output: "Chat is for when the output is a thought in your head, and Claude Cowork is for when the output is something you'll hand to someone else." Writing in June 2026, he said chat is not the "old" thing. He still uses it extensively to talk through a positioning problem, pressure-test an idea before committing to it, or ask random questions such as why his dog keeps licking the bed.